# Decision Guide: Retry the Call or Go to claude.ai's Settings?

The Claude Admin API's Add Project Tag Value endpoint adds a value to a project tag key's list. It is part of a beta for eligible Claude Enterprise organizations and requires the header `anthropic-beta: ce-project-tags-2026-10-09`. When a call does not succeed, the response tells you whether to send it again or to change something in claude.ai first.

| Response | What it means | What to do |
|---|---|---|
| `503` | The write may have applied. | Retry, which is safe. |
| `400`, `tag_key_not_list` | The key's `allow_any_value` is `true`. | Have an owner switch the key to a list in claude.ai's settings, or stop adding values. |
| `400`, `too_many_listed_tag_values` | The list holds the maximum number of active values. | Archive values in claude.ai's settings first. |

**Retry when you see `503`.** Do not assume that nothing happened, because the value may already be on the list. Repeating the request does no harm. A value that is already listed is returned unchanged, so inspect `archived_at` in the response as you would after any call.

**Decide what kind of key you want when you see `tag_key_not_list`.** A key that accepts any value is one for which the API does not list values or add them. If free-form values are intended, the call is unnecessary. If a fixed list is intended, an owner must make the switch before the endpoint will accept values.

**Make room when you see `too_many_listed_tag_values`.** The limit applies to active values on the key's list. Choose values to archive in claude.ai's settings, and then send the request again.